**A slow tool finishes after its thread is gone**

A custom tool that takes a long time may finish after the server has archived the workflow run thread that called it in Claude Managed Agents (beta). The result then changes nothing, and sending it can produce a 400. Slow human approvals look different: a confirmation sent too late gets a 200 even though the tool may never have run. To decide what to do with a refused result, find the calling thread in the session's thread list, and discard the result if the thread's status is `terminated`.